# Attach Bundle and List Bundle Targets supply the ID for Detach Bundle

Attach Bundle and List Bundle Targets are two Claude Tag endpoints of the Claude API that return the Bundle Target identifier, a string starting with `btgt_`. That value is what the beta Detach Bundle endpoint expects as its `target_id` path parameter when it detaches a Bundle from a Slack channel or Slack workspace. The channel's or workspace's own identifier cannot stand in for it.